Most Anthropic SDK languages let a SPIFFE workload choose between two sources for the JWT-SVID, the identity token it exchanges for Claude API access. One source is a file refreshed by spiffe-helper, and the other is a token provider that fetches the JWT-SVID from the SPIFFE Workload API. A single SDK rejects the second approach because it does not accept a token provider, which leaves the spiffe-helper file as the way to go. That exception is the Java SDK.